Suppose two clusters and one host of a Claude Enterprise MCP tunnel all used a connect token that leaked. Revoking it disconnects all three until they get new tokens, so three replacements are needed. The work is split between two people. Deployment belongs to the engineer who runs the tunnel stack. Creation belongs to an Owner or Primary Owner, who hands the tokens over by way of your secrets manager after making them under **Connect tokens** on the tunnel's page in claude.ai.